The build directory for a Claude Enterprise MCP tunnel image that trusts a forward proxy starts out empty and ends up with two files. One is `forward-proxy-ca.crt`, the proxy's certificate authority (CA) certificate in PEM format, with no private key and no other CA in it. The other is this Dockerfile, which copies the certificate into the image:

```dockerfile
# check=skip=InvalidDefaultArgInFrom
ARG IMAGE
FROM ${IMAGE}
COPY --chmod=644 forward-proxy-ca.crt /etc/ssl/certs/forward-proxy-ca.crt
```